**The Files API list endpoint: order and page size**

The list endpoint of the Claude Files API returns uploaded files sorted newest first, one page for each request. A page holds up to 20 files when the request says nothing about size. Setting the `limit` parameter changes that number, and 1,000 is the highest value allowed. A workspace holding more files than one page can show needs further requests to see the older ones.